**`created_by`, `redacted_by`, `created_at` and `redacted_at` on a memory version**

`created_by` and `redacted_by` are objects in the sample memory version returned by Redact a Memory Version, a beta Claude API endpoint. Each has a `session_id` and a `type` of `"session_actor"`. Their companions `created_at` and `redacted_at` are timestamp strings. A memory version is one entry in a memory's history, and this excerpt uses placeholder values:

```json
{
  "created_at": "2019-12-27T18:11:19.117Z",
  "created_by": {
    "session_id": "x",
    "type": "session_actor"
  },
  "redacted_at": "2019-12-27T18:11:19.117Z",
  "redacted_by": {
    "session_id": "x",
    "type": "session_actor"
  }
}
```